**A cleanup that went too far: conversation with a new operator**

A new operator was tidying files for an upgrade of self-hosted Claude Managed Agents from 0.14.0 to 0.20.0 on Docker Compose, and asked a colleague to look.

"I removed everything old. Is that a problem?"

"Start with this mount in your new Compose file. It used to read `/srv/cma-onprem/certs:/etc/cma-onprem/certs`, and you renamed both halves. Only the container path after the first colon changes. The host path before it stays, or Docker mounts an empty directory. It should look like this."

```yaml
volumes:
  - /srv/cma-onprem/certs:/etc/cma-server/certs
```

"I also deleted the old action names from our policy engine."

"Put them back. That engine controls access in place of the built-in roles, and the old release still uses those names. They stay as long as we might roll back. The new names get added beside them in rules and grants. Search the new archive's documentation for `authorizer@v1` to find the table."

"And the rollback runbook? I changed it to the current command names."

"A rollback uses the old release's names. On 0.15.0 or earlier the `cma-server` service is `cma-onprem`, and on 0.14.0 or earlier `cma-server-admin` is `cma-onprem-admin`. We'd return to 0.14.0, so both apply."

"At least I left the old release's files alone when I pointed the connection string past PgBouncer."

"That edit is an exception to the usual rule. To leave transaction mode with a direct connection, we change both releases' files so that a rollback connects directly too. Then we apply it only to the release running now."